**We're scheduling a scope migration for all our linked customers. What's the worst that can go wrong mid-flight?**

A customer can end up with no working connection. In Linked billing (beta on the Claude API), the connection is what lets your app bill requests to the customer's Claude organization, and approving different scopes replaces it: the code exchange ends the earlier connection and makes a new one. Should that exchange fail with a 5xx response, the earlier connection might have ended already. Requests that you bill to that customer are then refused until a new exchange succeeds.

Treat a 5xx here as needing action. Send the customer to approve again with the new scopes, and if that exchange returns `invalid_grant`, unlink them and have them link again.